**Default MCP servers in Claude Code Action**

Claude Code Action (`anthropics/claude-code-action`) automatically configures two MCP servers, which supply tools to Claude:

1. The **GitHub MCP server**, for GitHub API operations.
2. The **file operations server**, for advanced file manipulation.

Automatic configuration does not grant use of them. Tools from these servers still need to be explicitly allowed through the `claude_args` input with the `--allowedTools` flag.